`legal_research_start_deep_research` is the MCP tool that the `cocounsel-legal:deep-research` skill in the CoCounsel Legal plugin uses to start Westlaw Deep Research:

```
legal_research_start_deep_research(query, jurisdictions)
```

The `query` parameter is a required string holding the legal research question. The `jurisdictions` parameter is an optional list of up to 3 strings, for example `["California", "New York"]`. The call returns a `conversation_id` and an initial `status`.